**Q: A colleague told me that Anthropic's Code Modernization Playbook treats modernization as purely a question of switching programming languages. I haven't read it yet, so is she right about that?**

No, a language migration is only one of three choices that the playbook lays out for IT and engineering organizations. The first is whether to maintain legacy systems or upgrade them. The second is the one your colleague has in mind: whether to "keep the lights on" or allocate engineering resources to migrating a codebase to Python or Java. The third is about architecture, and sets a "battle-tested monolith" (an application built as one unit) against decomposing it into microservices (smaller, separate services). Anthropic calls that decomposition a "complex journey" and calls the engineering resources at stake in a migration "precious."